A developer named Tomás sorts help requests with a list of trigger words, and he can't explain to his manager why a borderline message landed in one queue rather than another.

He can borrow the routing workflow from the Claude Cookbook's "Basic workflows" notebook (December 19, 2024), a Python sample that is not production code. Its first LLM call, the selector, must explain its reasoning in `<reasoning>` tags before it names a team in `<selection>` tags.

The recorded run shows what such an explanation looks like. For a ticket about bulk exporting data to Excel, the selector cited the keywords "export," "data" and "bulk export," along with the user's mention of the documentation. It judged the ticket a how-to question that required technical knowledge, rather than a billing, account or general product inquiry, and chose "technical".

```python
reasoning = extract_xml(route_response, "reasoning")
```

The `extract_xml` helper is imported from the notebook's `util` module.